**When did Claude Code cloud sessions get the ability to use tools on my own machine? I remember it being early December 2026.**

It was slightly earlier than that. Anthropic's Claude changelog announced the feature on November 30, 2026, in an entry titled "Local tools are now available in Claude Code cloud sessions." The entry carried a Beta label and described the feature as a research preview on the Pro, Max, and Ultra plans. Local tools here means that a Claude Code session running in the cloud can work with files and run commands on your computer, as long as the Claude desktop app is open and connected on that machine.